After Claude finishes a competitor report, users of a market research tool often want to ask about it or order a slide summary. The developer has been opening a fresh session each time and copying the earlier material into it by hand.

That copying is unnecessary in Claude Managed Agents (beta). The report was produced as an outcome, a deliverable defined by a `user.define_outcome` event and graded against a rubric. Once that outcome reaches a terminal result (`satisfied`, `max_iterations_reached`, `failed` or `interrupted`), the same session is reusable.

For a question such as why one competitor ranked first, the app continues conversationally with a `user.message`. For the slide summary, it sends a new `user.define_outcome` with its own rubric. The session retains its history across chained outcomes, so the earlier work on the report remains part of the session.